While cleaning up a Claude Desktop profile, a junior administrator at a publisher wants to clear the list of permitted organizations for now. She can't decide between deleting the entry and leaving an empty list, and she assumes both do the same thing.

They have opposite effects. In Claude Desktop 5.11492.0 or later, `enforceConsoleSignInOrgList` makes the app refuse Claude Console sign-ins from organizations that `forceLoginOrgUUID` doesn't list. The edge cases work like this:

- If `forceLoginOrgUUID` is unset or blank, `enforceConsoleSignInOrgList` limits nothing.
- If `forceLoginOrgUUID` is `[]` or unreadable while `enforceConsoleSignInOrgList` is on, the app allows no Claude Console organization.
- If the value of `enforceConsoleSignInOrgList` is itself unreadable, it counts as `true`.

An empty array would therefore refuse every Claude Console sign-in. If she wants no limit, she can set `enforceConsoleSignInOrgList` to `false` or remove it.